**"Test sign-in" vs. "Copy test link": what's the difference?**

**Answer:** They lead to the same place, your connector's test page on claude.ai for the beta **Continue with Claude** sign-up flow, but they suit different accounts. Both are in the Claude Console, on the OAuth app's **Settings** tab under **Connectors**.

* **Test sign-in**, on the connector's row, is for testing as the account that you use in the Console.
* **Copy test link**, in the row's menu, gives you a link that you then open as another account.

The second option means that your test account and your Console account needn't be the same. It helps when, say, your Console email already has an account in your product.